Mei-Ling writes firmware tooling inside a minimal Alpine container that has no JavaScript runtime. She asks what will happen if she adds Anthropic's terminal coding tool to the container's configuration and nothing else.

The claude-code devcontainer feature from anthropics/devcontainer-features installs the Claude Code CLI and requires Node.js and npm. It can attempt to install Node.js automatically. That automatic installation works on Debian/Ubuntu, Alpine, Fedora, RHEL and CentOS, so her Alpine container is on the list. When the feature installs Node.js this way, it uses a compatible LTS (long-term support) version, Node.js 18.x.

The attempt is best-effort, which Mei-Ling should weigh before depending on it. If she relies on it, her devcontainer.json needs only this entry:

```json
"features": {
    "ghcr.io/anthropics/devcontainer-features/claude-code:1": {}
}
```

Her alternatives are a base image that includes Node.js or the separate Node.js feature.